Elif writes Go, and her filter uses convenient helpers that split on any whitespace and any kind of line ending. Odd inputs make her program see something different from what gets sent onward.

Her program is a request hook for Claude Code's self-hosted Agent Proxy, the executable named `request` that reads HTTP/1.1 on standard input. A hook should parse the request as the proxy forwards it: read the input as bytes, split lines at CRLF only, and split the request line at the ASCII space only. In Go, the query is parsed with `url.ParseQuery`, and the request is blocked if that returns an error. With `rawQuery` holding the query text from the target:

```go
params, err := url.ParseQuery(rawQuery)
if err != nil {
	os.Exit(2)
}
```

Exit code 2 gives the session a 403, and Elif's rules use `params` only after a clean parse.